Claude can perform a useful first-pass security review of AI-generated code, and Anthropic's "The Founder's Playbook: Building an AI-Native Startup" says such a review will catch a meaningful fraction of common vulnerabilities. The guide calls it a good habit to build into the loop before shipping. It also sets a limit: the review does not substitute for security tooling or, at higher stakes, for a human reviewer, and founders who treat it as a substitute "are the ones who end up in the breach stories."